**Q: Our chat app lets users fix a typo in an old message and continue. Harmless on Claude Fable 5.2, right?**

It isn't harmless. Editing an earlier message between requests invalidates the thinking blocks that come after the changed content. Rebuilding `system` or `tools` has the same effect, and so does compacting the conversation on the client.

When a later request sends one of those invalid blocks back to Claude Fable 5.2, the default result is a 400 error. With `prefix_mismatch_behavior` set to `"drop_block"`, the API discards the block instead. Use `"drop_block"` as a stopgap while you remove the edits, since dropping blocks can raise output tokens. The lasting fix is an append-only history.